Farid calls `claude -p` from a nightly script to summarize build logs. Each run fires his personal hooks and syncs plugins that the job never uses, and he has been moving configuration files aside before every call.

The `--bare` flag, added in Claude Code 2.1.81 on March 20, 2026, was made for scripted `-p` calls. It skipped hooks, LSP, plugin sync and skill directory walks, and it fully disabled auto-memory.

Authentication is the catch. OAuth and keychain auth were disabled under `--bare`, so the flag required either `ANTHROPIC_API_KEY` or an `apiKeyHelper` supplied via `--settings`. Farid's interactive login does not carry over, so he passes a key:

```bash
ANTHROPIC_API_KEY="$NIGHTLY_KEY" claude --bare -p "Summarize build.log"
```

Version 2.1.83 (March 25, 2026) later made `--bare -p` about 14% faster to the API request.